After two courier firms merged, their developer had to put both parcel systems behind one Claude Managed Agents agent (beta). Each system has its own MCP (Model Context Protocol) server on the private network, and a self-hosted sandbox worker wraps their tools as custom tools. Most convert directly, but two situations call for manual work.

The first is a shared name: both servers offer `track_parcel`, and names must be unique within the agent. She defines the wrapper herself under a prefixed name, such as `north_track_parcel`, and has it call the server's original `track_parcel`.

The second comes from schema generation. One server uses Pydantic, a generator that factors shared models like `Address` into `$defs`. Because `input_schema` rejects reference keywords such as `$ref` anywhere, she inlines those schemas, writing each definition out where it is used, before declaring the tool.